"Why can't it just fill in the dates it already knows?" asks a general counsel who is setting up deadline tracking for a dozen subsidiaries and would like to finish before lunch. The entity-compliance skill in Anthropic's claude-for-legal corporate-legal plugin rules out that shortcut with the instruction "Do not rely on a cached schedule." During initialisation, each entity's current filing schedule is to be confirmed with the registered agent or the relevant Secretary of State.

The skill's reason is that state filing schedules change, and it names three ways. Some states move from fixed dates to anniversary-based schedules and back. Fee structures are revised. Filing categories are reclassified. The tracker file therefore records the dates that she confirms, and the skill says to update them when her registered agent sends reminders.